Two people at the same pharmaceutical company face related deadlines. Ines, a bench-trained discovery scientist, has to propose new proteins worth pursuing for a disease area. Her director, Hal, has to decide which of several programs in the portfolio deserve continued funding. Both wonder whether one tool in Claude can serve them.

The Open Targets connector for Claude is intended for both roles. It suits target discovery scientists like Ines, whose work is identifying novel therapeutic targets. It equally suits research directors, team or project leads and portfolio managers like Hal, who handle strategic decision-making and portfolio management. The connector gives Claude access to the Open Targets Platform, which builds and scores target-disease associations from publicly available datasets. On a Team or Enterprise plan, an Organization Owner can add it through Admin settings > Connectors.